# True or false: customer-managed encryption keys on Claude Platform on AWS

Each claim concerns customer-managed encryption keys (CMEK), where an AWS KMS key from your own AWS account is attached to a workspace.

**1. "Every organization that uses AWS KMS follows the Claude Platform on AWS steps."**
False. Those steps are for organizations whose Claude Console sidebar displays **Account managed by AWS**. Others use "Set up CMEK with AWS KMS".

**2. "A principal that can sign in can also add keys."**
False. Signing in takes `aws-external-anthropic:AssumeConsole`, while adding a key takes `aws-external-anthropic:RegisterKey`.

**3. "Viewing keys takes two actions."**
True: `aws-external-anthropic:ListKeys` and `aws-external-anthropic:GetKey`.

**4. "With correct IAM permissions, the attach always goes through."**
False. Anthropic can refuse it unless the Compliance API is on and the organization has Anthropic's approval for Access Transparency.

**5. "The sample key policy gives Anthropic's service principal `kms:*`."**
False. In that policy, versioned `"2012-10-17"`, only `AccountRootAdmin` grants `kms:*`, and it goes to `arn:aws:iam::<AWS_ACCOUNT_ID>:root`, where the placeholder is the ID of the account hosting the organization. The principal `aws-external-anthropic.amazonaws.com` receives four actions across two statements: `kms:Encrypt`, `kms:Decrypt`, and `kms:GenerateDataKey` in `AllowClaudePlatformOnAWSCrypto`, and `kms:DescribeKey` in `AllowClaudePlatformOnAWSDescribe`.

**6. "The describe statement can skip `aws:SourceArn`, since it doesn't encrypt anything."**
False. Both service principal statements need that condition.